Bing Webmaster Tools by Markifact, a plugin in the Claude marketplace, shows three items under "What's included" on its listing. The first is Markifact, a connection to `api.markifact.com`. The second is `bing-webmaster`, which is for working in Bing Webmaster Tools through Markifact. The third is `getting-started`, which is for onboarding or guidance on the plugin's workflow.